Owen builds the website for a community theatre. He edits code in his terminal, then switches to the browser to click through the ticket page, then switches back. He wonders whether the coding tool he already uses could operate the browser as well.

Claude Code, Anthropic's agentic coding tool, added a feature for this in version 2.0.72: Claude in Chrome (Beta). It lets users control their browser directly from Claude Code. The feature works together with the Chrome extension, found at https://claude.ai/chrome, so that extension is the piece Owen needs on the browser side.

One condition is in the name itself. Claude in Chrome was labelled Beta when it arrived in 2.0.72, so Owen would be adopting a feature introduced at that stage.